A volunteer at a community theater is scripting questions about a lighting-rig manual and wants the terminal to say why any turn fails to reuse the cached prompt.

Cache diagnostics on the Claude API fits into a Python loop in four steps. Append the user message, call the API with the previous response's `id`, print the reason if one arrived, then store the reply and the new `id`.

```python
client = anthropic.Anthropic()
SYSTEM = "You answer questions about a lighting manual. <document>...</document>"
messages = []
prev_id = None

for question in ["Summarize chapter 1.", "Now chapter 2."]:
    messages.append({"role": "user", "content": question})
    response = client.beta.messages.create(
        model="claude-opus-5-6",
        max_tokens=1024,
        cache_control={"type": "ephemeral"},
        system=SYSTEM,
        messages=messages,
        diagnostics={"previous_message_id": prev_id},
    )
    if (
        response.diagnostics is not None
        and response.diagnostics.cache_miss_reason is not None
    ):
        print(response.diagnostics.cache_miss_reason.type)
    messages.append({"role": "assistant", "content": response.content})
    prev_id = response.id
```

`prev_id` begins as `None`, which opts in on the first turn. Both `None` checks are needed, because `diagnostics` can be null and `cache_miss_reason` is null while a comparison is pending.